**Q: `model`, `speed`, `context_window`, `inference_geo`: all null in my Claude Enterprise per-user cost rows. Why?**

Each is null unless you put that dimension in `group_by[]` on the legacy `GET /v1/organizations/analytics/user_cost_report` endpoint (Claude Enterprise plan, `read:analytics` scope). Once grouped, you get:

- `context_window`, the pricing tier: `0-200k` or `200k-1M`
- `inference_geo`, the inference region: `global` or `us`
- `model`: a name such as `claude-opus-5-5`
- `speed`, the inference mode: `fast` or `standard`

Some nulls survive grouping. `context_window` can be null on rows with no tier, such as code execution. `model` can be null when cost isn't attributed to a specific model, such as code execution or some flat fees. `inference_geo` can be null where the region is unset; those are the rows `inference_geos[]=not_available` matches.